Priya, a backend developer at a logistics company, opens her laptop ten minutes before the team's morning check-in and cannot remember everything she touched the day before. Her work is scattered across commits, tickets and chat threads.

The `/standup` skill in the Engineering plugin is built for this. It lives at `engineering/skills/standup/SKILL.md` in Anthropic's knowledge-work-plugins GitHub repository, and its job is to generate a standup update by pulling together recent activity across a user's tools. The plugin is primarily designed for Cowork, Anthropic's agentic desktop application, and also works in Claude Code. Priya installs it with two commands:

```bash
claude plugin marketplace add anthropics/knowledge-work-plugins
claude plugin install engineering@knowledge-work-plugins
```

She then types `/standup`. With her tools connected, Claude gathers the activity automatically; without them, she describes her day and Claude structures it.